**Q: My Microsoft Foundry resource exists. How does Claude Desktop know which Claude models it can use? Is creating the resource enough?**

Creating the resource is only the first step. For Claude Desktop on 3P (third-party) with Microsoft Foundry, the administrator next opens the Microsoft Foundry portal for that resource and deploys the Claude models the organization intends to serve.

Each deployment has a deployment name. Record every one, then list those names in the `inferenceModels` configuration key. The values that belong in `inferenceModels` are the deployment names from your Microsoft Foundry resource, so copy them from the portal as you create each deployment.